A finance analyst named Owen has to explain to leadership how this quarter's Instagram and TikTok advertising compares with last quarter's. He wants numbers he can check, and he must not alter any live campaign while gathering them.

The `adspirer-social-ads-performance` skill, part of Adspirer's Adspirer Social Ads plugin for Claude, analyzes Meta and TikTok campaign performance through Adspirer on a read-only basis. It covers spend, CPA (cost per acquisition), ROAS (return on ad spend), CTR (click-through rate), pacing and period comparisons, and it includes attribution and tracking checks.

Because the skill only reads, Owen's analysis leaves the campaigns as they are. He can ask Claude for a comparison of the two periods on these measures, with attribution and tracking checked as part of the analysis.